Priya runs lifecycle marketing for a subscription coffee company. She already plans her week in Claude and would like it to work directly inside the tool where her emails and customer records live, so that she no longer copies numbers and drafts back and forth.

Her company uses Customer.io, so the Customer.io connector in the Claude marketplace fits. It links Claude to her Customer.io accounts and workspaces with read, write, and delete access, granted through OAuth sign-in. The connector is meant for creating automations, segments, and emails, for analyzing campaign performance, and for managing customer data in a workspace. Priya opens the marketplace listing, selects "Add to Claude," and signs in. After that, Claude can both look things up in her workspace and change them.